A freelance developer named Tomás is writing a language-practice tool in TypeScript. With the Claude Agent SDK's V1 `query()` function, handing over the prompt and reading the replies happen in one construct, and he would prefer one step that delivers the learner's sentence and another step that reads what comes back.

That difference separates the two API styles in the Claude Agent SDK. V1 `query()` is an async generator of all messages: one call produces the whole message sequence. The V2 Session API, whose functions are prefixed `unstable_v2_`, divides the job into a `send()` call and a `stream()` call on a session object.

```typescript
await using session = unstable_v2_createSession({ model: 'sonnet' });
await session.send('Hello!');
for await (const msg of session.stream()) { /* ... */ }
```

Here `send()` delivers the learner's input, and `stream()` yields the messages to iterate over.